**Picking up after a usage limit without an alarm clock**

Tomasz builds a hobby flight simulator in the evenings with Claude Code, signed in with his claude.ai account. Whenever he hit his usage limit halfway through a refactor, he set a phone alarm for the reset time, walked back to the keyboard and typed "carry on".

The alarm stopped being necessary with Claude Code 2.1.234 (August 17, 2026). That release began continuing a session automatically when a claude.ai usage limit resets, so the work resumes without a new message from him. He can confirm his version with `claude --version`.

If Tomasz would rather decide for himself when work restarts, he opens `/config` and turns off the option named "Continue automatically at usage limit".